A contract research consultant inherits a half-finished protocol from a colleague. She has the project folder but none of the chat in which the early stages were produced, and she asks whether the remaining stages need that discussion.

By design they do not. The protocol came from the clinical-trial-protocol-skill in the anthropics/life-sciences repository, whose steps are carried out by subskills, markdown instruction files such as `references/04-protocol-operations.md`. Each subskill is designed to read only from waypoint files, the JSON and markdown outputs stored in `waypoints/`, and not from conversation history. Each is also meant to produce complete output in a single execution, to avoid depending on conversation context from previous steps, and to be runnable standalone. With `waypoints/intervention_metadata.json` and the other waypoint files in place, she can restart the skill and it resumes from the next incomplete step.